At a university IT office, an administrator learns that the campus login service signs its tokens with something other than RS256. She is about to hand a developer the MCP authorization example server for protocol version 2026-07-28 and wants to flag what must change.

The TypeScript, Python and C# examples are all set up for JWT access tokens signed with RS256. The setting is written `RS256` in TypeScript and Python, and `RsaSha256` in C#. If the authorization server, the service that issues the tokens, uses a different signing algorithm, this value has to be changed to match. In TypeScript it sits in the verification options:

```typescript
algorithms: ["RS256"],
```

Python carries one extra condition. After the algorithm is changed, the keys that the authorization server publishes must have an `alg` value, so she should check the published keys before a Python developer starts.